Re-sending the same PDF or spreadsheet with every request is unnecessary on the Claude Platform. A document can be uploaded a single time, and each later request points to it by its ID. Files that an agent produces can also be downloaded afterward. The feature behind this is Anthropic's Files API, which serves as storage for both the documents an agent reads and the ones it writes.